Hank is drawing a chart of who pays for what. His agency has a research office, a legal office and a field operations group, each set up as its own organization in Claude for Government. He wonders whether research and legal can spend from one pot of money, and whether field operations could split its usage across two pots.

The pot is a **billing account**, a pool of dollar credit that Anthropic sets up for the tenant. Sharing works in one direction. Several organizations may share the same billing account, so research and legal can draw on a single balance. Each organization, however, is linked to exactly one billing account, so field operations cannot be attached to two. On Hank's chart, every organization gets one arrow, and multiple arrows may point at the same account.